A bicycle manufacturer's weekly engineering newsletter is generated by a Python job, and the author wants one line in it stating the newest version number of the company's parts-lookup plugin. She has the plugin's ID but is unsure where it goes in the SDK call.

In a Claude Enterprise organization, the Plugins API fetches one version through `client.organization.plugins.versions.retrieve` in the Python SDK. The positional argument is the version: a version ID, or `latest` for the one the plugin's `latest_version_id` identifies when the request is made. The plugin's ID goes in the `plugin_id` keyword.

```python
client = anthropic.Anthropic()

version = client.organization.plugins.versions.retrieve(
    "latest",
    plugin_id="plugin_01Hq3vX8kZcN2mB7pR4tY9wL",
)

print(f"id: {version.id}")
print(f"manifest_version: {version.manifest_version}")
```

`version.id` holds an identifier starting with `pluginver_`, while `version.manifest_version` holds a value such as `1.5.0`, which suits the newsletter. The call requires an Enterprise Admin API key with the `read:plugins` scope.